Zero occurrences of the old text means your application has nothing to replace, and Claude needs to be told. For the Claude API's text editor tool (`str_replace_based_edit_tool`), the reply is a `user` message with a tool result flagged as an error, inviting Claude to check its text and retry. That response is the no-match error for the `str_replace` command.

```json
{
  "role": "user",
  "content": [
    {
      "type": "tool_result",
      "tool_use_id": "toolu_01A09q90qw90lq917835lq9",
      "content": "Error: No match found for replacement. Please check your text and try again.",
      "is_error": true
    }
  ]
}
```